**Update checks on Homebrew installs of Claude Code**

When developers install Claude Code with Homebrew on a restricted network, the update version check needs one extra host in the proxy configuration and firewall rules. An organization whose developers install Claude Code some other way, for example through npm or the native installer, can skip it, because those installs never call it. The Homebrew-only host is `formulae.brew.sh`.